`ant auth login` signs a developer in and leaves behind a profile that the Anthropic Java SDK can use as credentials for the Claude API. The method that picks it up is `AnthropicOkHttpClient.fromEnv()`. The profile is one of three accepted credential sources; the other two are the environment variables `ANTHROPIC_API_KEY` and `ANTHROPIC_AUTH_TOKEN`. The Java line stays identical whichever is used.

```java
AnthropicClient client = AnthropicOkHttpClient.fromEnv();
```